**Q: I've got two things to wire into my Claude Agent SDK project: some helper agents, and code that fires at certain moments in the session. Which options are those, and are they named differently in Python?**

The helper agents are called subagents, and their definitions go in the `agents` option. Code that fires at set moments is a hook, and the `hooks` option holds those callbacks, which run at lifecycle points. Both names are single words, so they are spelled `agents` and `hooks` in TypeScript's `Options` and in Python's `ClaudeAgentOptions` alike.

Settings files such as `.claude/settings.json` can also hold hooks. Which of those files load is controlled by a different option, `settingSources` in TypeScript or `setting_sources` in Python.